Claude Desktop on third-party (3P) is the deployment mode of Claude Desktop that routes model inference through a provider the organization configures. With Google Cloud's Agent Platform or Amazon Bedrock as that provider, it does not send user data, prompts, or completions to Anthropic. As a result, Anthropic does not interact with protected health information (PHI) that a user may upload. One exception exists, and it is limited to Google Cloud's Agent Platform: turning on data sharing for a Claude model gives Anthropic access to users' prompts to that model and to the model's responses.